**Two added directories with the same skill name (Claude Agent SDK)**

Suppose a Claude Agent SDK session adds `../api` first and `../web` second, both contain a skill called `verify`, and there is no other `verify` skill. The first keeps the name `verify`, and the second becomes `web:verify`. A clash with an enterprise, personal, or project skill triggers a prefix too. This renaming applies to directories passed through `additionalDirectories` in TypeScript or `add_dirs` in Python, needs Claude Code v2.1.309 or later, and determines what you write in the `skills` option, which lists the skills Claude may invoke:

```typescript
const options = { skills: ["verify", "web:verify"] };
```